**Q: I'm new to this. A production record shows output against a work order that our ERP has never heard of. What is that called, and what does it mean?**

The data-consolidate skill in Anthropic's Claude for Manufacturing plugin calls this Class 1, an orphan record: a record that references a key which does not exist on the other side of the join at all. Its example is output reported against production work order `WO-88213` when no such work order exists in NetSuite. The skill detects an orphan when the key is well-formed and no rung of the normalization ladder, its ordered series of key clean-up steps, produces a match. The situation means one of three very different things: somebody ran an unauthorized job, the work order was deleted after the fact, or the two exports are from different dates.